Text that shows up piece by piece in a chat window, and is still there after the customer leaves the page and comes back, depends on several parts working together in a Claude support agent. The front end has to accept text in chunks, and it renders every chunk on arrival so the reply resembles live typing. Separately, the application stores the complete response for later viewing. The chunked replies themselves come from the Anthropic Streaming API, which the developer adopts as the first of these four steps.